**Q: Skill download events: whole skill or just part of it? How to tell?**

Read `download_kind`. Each `claude_skill_downloaded` activity from the Claude Compliance API (GET `/v1/compliance/activities`) carries this required field along with a required `skill_id` for the skill that was downloaded. The values are "bundle" for the whole bundle, "file" for one file, "instructions" for the instructions alone, and "unspecified".

```json
{
  "type": "claude_skill_downloaded",
  "download_kind": "file"
}
```

In this excerpt, the member took one file rather than the full bundle. Since both `download_kind` and `skill_id` are required, you can group download records by skill and by kind.